Listing every Zoom Room tag and creating a new tag are two calls to one Zoom Rooms API path, which carries no ID placeholder. Relative to the base URL `https://api.zoom.us/v2`, they look like this:

```
GET  /rooms/tags
POST /rooms/tags
```

In the rest-api skill of the Zoom plugin for Claude, `rooms.md` names the listing operation `listZoomRoomTags` and the creating operation `createZoomRoomTag`.